**Design note: two callers share one outbound path in a Claude Code channel**

A two-way channel is an MCP server that carries messages into and out of a Claude Code session. Channels are in research preview, and Team and Enterprise organizations must enable them explicitly. In the TypeScript example `webhook.ts`, two different parts of the system produce outbound text, and both use a helper named `send()`.

**Claude calls the `reply` tool.** The server's `instructions` string says that messages arrive as `<channel source="webhook" chat_id="...">` and directs Claude to respond with the reply tool, passing along the tag's `chat_id`. A `ListToolsRequestSchema` handler advertises `reply` with two required strings, `chat_id` and `text`. A second handler runs it:

```ts
mcp.setRequestHandler(CallToolRequestSchema, async req => {
  if (req.params.name === 'reply') {
    const { chat_id, text } = req.params.arguments as { chat_id: string; text: string }
    send(`Reply to ${chat_id}: ${text}`)
    return { content: [{ type: 'text', text: 'sent' }] }
  }
  throw new Error(`unknown tool: ${req.params.name}`)
})
```

**Claude Code calls the permission handler.** When a permission dialog opens, Claude Code, and not Claude, invokes the handler for `notifications/claude/channel/permission_request`. It supplies `request_id`, `tool_name`, `description` and `input_preview`, and the last two should be treated as untrusted. `PermissionRequestSchema` is the zod schema for that method and its four fields:

```ts
mcp.setNotificationHandler(PermissionRequestSchema, async ({ params }) => {
  send(
    `Claude wants to run ${params.tool_name}: ${params.description}\n` +
    `${params.input_preview}\n\n` +
    `Reply "yes ${params.request_id}" or "no ${params.request_id}"`,
  )
})
```

**Where the text goes.** `send()` writes each message as `data:` lines to every listener on `GET /events`, an SSE stream that stays open. Together with `POST /` for inbound traffic, this makes both directions testable from curl.